# Questions and answers: how Prosper Global protects data when using Claude

**What deployment is this about?**
Prosper Global, a global humanitarian organization, runs more than 200 programs in 35+ countries. It piloted Claude with 13 teams, and 98% of pilot users reported that their workflows became faster. The answers below come from Nayid Orozco, who manages the deployment and spoke with Anthropic for a "Claude for Nonprofits" Q&A.

**What protects the communities behind the reports?**
Orozco named two things: how data is handled, and human oversight.

**What happens to data before it reaches Claude?**
Prosper Global screens the material and redacts direct identifiers and the most sensitive content before anything goes in.

**How long are inputs and outputs kept?**
According to Orozco, they are retained for a default period for abuse detection and are deleted afterward.

**Is the organization's data used to train models?**
No. Orozco said that under Prosper Global's Enterprise commercial terms, customer data is never used to train the models.

**Where is this recorded?**
Prosper Global documented all of these data practices in a formal privacy impact assessment.

**What did oversight look like?**
In Orozco's words, "we kept a human in every loop that mattered."

**What does Orozco recommend to other humanitarian organizations about privacy?**
The advice is to begin with something small and bounded and to treat data protection as the first concern instead of the last. Before any real use case is scaled, it should get its own privacy impact assessment. Orozco's reasoning is that "the risk lives in the use case, not in the tool."